A research assistant, Noor, hesitates before clicking through the import in Claude Desktop on third-party (3P). Her computer holds tasks and Code sessions from an earlier Claude Desktop install, and she worries that bringing them into the new setup will empty the place they came from.

Step 2 of the **Import from Claude** wizard, **Claude & Code**, makes copies. Local sessions are copied, never moved, so Noor's original history remains exactly where it was. She can pick how far back to include, add a backup folder if she has one, and move on to **Review**. Clicking **Import** there places the copies in the local session store, where she can continue the work with her organization's own inference provider while the originals stay untouched.